**Spotting failed file access in Claude projects**

If a request tries to reach a file in a Claude project and fails, the Compliance API activity feed holds a record of the attempt. The record always names the file that was requested, with an ID in the form "claude_file_01HX..." under `claude_file_id`, and always includes `claude_project_id`. To retrieve these events, filter on the type `claude_project_file_access_failed`, which returns `ClaudeProjectFileAccessFailed` objects.

```
GET /v1/compliance/activities?activity_types[]=claude_project_file_access_failed
```